Once an AWS KMS key is ready for use as a customer-managed encryption key (CMEK), it still has to be registered with Claude Platform on AWS and attached to a workspace. An administrator can do this in the Claude Console. A team that prefers API calls to a console has a second option, with IAM actions providing the authorization: the external key endpoints.